**Q: As far as I know, Claude Enterprise adoption numbers only exist in the claude.ai dashboard. Am I stuck copying them into our warehouse by hand?**

No. The Claude Enterprise Analytics API exposes engagement, adoption and cost data programmatically, and its endpoints are listed at https://platform.claude.com/docs/en/api/beta/organization/analytics. It covers user activity, active-user summaries, and project, skill and connector usage, plus cost and usage reports.

Your organization's primary owner creates an Analytics API key on the API settings page in claude.ai. A Console Admin API key won't work here. Send the `anthropic-version` header on every request, and plan around the default limit of 60 requests per minute per organization.

Claude Code activity through Amazon Bedrock is not returned. With customer-managed encryption keys, some Claude Code and Cowork counts can be zero or lower than actual use.